**Working with files and skills over raw HTTP**

When a developer writes HTTP requests by hand for an application that uses Claude Managed Agents (beta), some requests need only the version header and the key:

```
anthropic-version: 2026-10-21
x-api-key: <key>
```

No `anthropic-beta` line is required on these because the APIs they reach are out of beta. The two APIs in question are the Files API and the Skills API. Calls to agents, environments or sessions in the same application still need the Managed Agents beta header.